A board-game publisher's config diff never comes back clean. The file ranks Claude's Slack add-ons by team priority, but each read returns them in another sequence.

Sequence can't be rearranged with Update Bundle Plugins in the Claude Tag API (beta, Claude Enterprise organizations only). A Bundle, meaning the instructions and access attached to Slack channels or workspaces, leaves retained plugins in their existing order and appends new ones behind them in the order sent.

Suppose the Bundle holds rules, art and pricing plugins in that order. The request's `plugin_ids` lists a new shipping plugin, then pricing, rules, art, then a new playtest plugin. The resulting order is rules, art, pricing, shipping, playtest.

The diff should compare the two lists as sets of IDs and ignore position. Resending the ranked list won't move plugins that the Bundle already holds.